**Combining Projects and Skills**

Projects and Skills are worth using together when you want both persistent context and specialized capabilities, Anthropic's "Skills explained" guide (March 5, 2026) suggests. A Project holds always-loaded background material, and a Skill adds procedural knowledge that loads when relevant. The guide's example is a "Product Development" project containing product specs and user research, paired with Skills for creating technical documentation and for analyzing user feedback data.